**Filtering a session's events down to inference and grading**

Isolating model inference and grader activity from everything else in a Claude Managed Agents session takes a single prefix check, since event types use dot notation grouped by namespace. The start and completion of inference arrive as `span.model_request_start` and `span.model_request_end`. In outcome-oriented sessions, the grader's progress arrives as `span.outcome_evaluation_start`, `span.outcome_evaluation_ongoing` and `span.outcome_evaluation_end`. All five belong to the `span` namespace.